# Troubleshooting search results in Managed Agents

These entries cover `search_result` blocks, the content blocks that hand Claude your retrieved text with a source and title, when they are sent through Managed Agents on Claude Platform.

**The agent's replies contain no citations, although citations are enabled.**
Nothing is misconfigured. The `agent.message` events that Managed Agents emits do not include citations, and setting `citations.enabled` to `true` does not change that. An application that needs citation references attached to response text gets them from the Messages API, where enabled citations appear on the text blocks that draw on a search result.

**Can the `citations` field be dropped, since the replies don't show citations?**
No. Managed Agents requires `citations` on each `search_result` block, with `enabled` set to `true`. Check that the code building your tool results adds this to every block:

```json
"citations": { "enabled": true }
```

**Search results sent in a `user.message` event aren't accepted.**
Managed Agents takes `search_result` blocks in tool results only. Move the blocks into a tool result, such as a `user.custom_tool_result` event. Code ported from the Messages API can hit this problem, because that API does allow the blocks directly in a user message.

**It is unclear whether the platform supports the combination.**
Search results through Managed Agents are available for all models on three platforms: the Claude API, Claude Platform on AWS and Claude Models on Google Cloud (Anthropic managed). On those same three, the Messages API supports search results too. If your deployment runs on one of them, look at the placement of the blocks and the `citations` field first.